**I gave `betaTool()` a JSON Schema, so the runner enforces it on Claude's tool input, right?**

No. In the Claude TypeScript SDK, the beta tool runner performs no runtime validation for a JSON-Schema tool created with `betaTool()`. Your `run` function, the code that executes when Claude calls the tool, has to check its own input, for example by confirming that required fields exist and have the types you expect.

The behavior you are thinking of belongs to the other helper, `betaZodTool`. For those tools the runner validates each input against the Zod schema before it calls `run`. So you have two options: keep `betaTool()` and validate inside `run`, or define the tool with `betaZodTool` and let the runner reject malformed input.